Ruth sits on a board and receives a report about control problems that are described as serious but short of the worst category. She wants to know what this middle label means and why it reached her.

The audit-support skill in Anthropic's finance plugin (knowledge-work-plugins repository) calls the category a significant deficiency. It is a deficiency, or a combination of deficiencies, that is less severe than a material weakness yet important enough to merit attention by those charged with governance. A material weakness, by the skill's definition, involves a reasonable possibility that a material misstatement of the financial statements will not be prevented or detected on a timely basis.

Several problems together can earn the label, not only a single one. The skill notes that "significance" and "materiality" are context-specific concepts ultimately assessed by auditors.